The pitch-deck skill of Anthropic's Pitch Agent plugin describes how to style table rows in its `formatting-standards.md` reference. The header row has bold text, a shaded background in the template's brand color and a contrasting text color for readability. The summary or total row has bold text, a heavier top border as a separator line and distinct background shading. Light shading on alternate rows is optional and improves readability.